A vendor ships an upgrade, the table underneath a connector's view changes, and no error appears; from then on the view gives back wrong results or comes back empty. This pattern is called schema drift. It is the way a tier 4 connector fails, according to the table of failure modes by connector tier in the custom-connector skill of Claude for Manufacturing, Anthropic's plugin in the claude-plugins-official repository.